# How to verify that scripts are off in SSH and WSL previews in Claude Desktop

The `disableRemotePreviewScripts` managed setting, when `true`, keeps HTML files from SSH and WSL sessions from running scripts in the Code tab of Claude Desktop. It covers the Browser pane from Desktop v5.1231.0 and the file pane from v7.37095.0. After you deploy it, restart Desktop on the computer you want to check and test both panes.

**Step 1: the Browser pane.** In an SSH or WSL session, open any HTML file in the Browser pane and read the notice above the preview. A notice that says nothing about scripts means scripts still run on this computer.

**Step 2: the file pane.** Select **Files**, open the same file from the file tree, and wait a few seconds. With scripts off, the pane offers no **Preview** (an eye icon) for the file. If you see the page itself, or **Preview** is still offered, scripts still run in that pane.

**Step 3: if either test fails,** check three things:

- Desktop's version, which must be v7.37095.0 or later for the file pane.
- The key's location. Desktop reads it from server-managed settings, or from a Claude Code MDM policy or managed settings file on the computer that runs Desktop. With a third-party provider, use the MDM policy or the file.
- The value, which must be the JSON Boolean `true`.

**Versions before v5.1231.0.** Update Desktop, or also set `disableBrowserExternalNavigation` to `true`, which stops scripts in the Browser pane's SSH and WSL previews. That key does much more: it blocks all external navigation in the Browser pane, even to sites on your organization's allowlist. Localhost dev servers and file previews keep working in the Code tab, but the built-in browser in Cowork and chat turns off entirely.